**`sensitive` on a Claude Code plugin `userConfig` option**

`sensitive` is an optional field of a `userConfig` option, one of the values that a Claude Code plugin asks users to supply. Setting it to `true` has two effects: the input is masked, and the value is stored in Claude Code's credential store instead of `settings.json`.

```json
{
  "userConfig": {
    "api_token": {
      "type": "string",
      "title": "API token",
      "description": "API authentication token",
      "sensitive": true
    }
  }
}
```